# Test plan for a project tag reporting client

These cases exercise a client of the Usage and Cost Analytics API's reports by project and project tag (beta, header `analytics-usage-cost-2026-08-24`). A project tag is a key with a value assigned to a project. Each case states the API behavior that the client must handle.

| Case | Setup | Expected API result |
| --- | --- | --- |
| Wrong case | Filter on `emea` when the stored value is `EMEA` | No rows, since values are case-sensitive |
| Unknown key with a value | Filter on a value under a tag key that the organization hasn't created | No rows |
| Unknown key, empty entry | Send an empty entry under a tag key that the organization hasn't created | All usage matches |
| Time buckets | Set `time_bucket_width` | One row per period, with the ID and tag value repeated |
| Extra grouping | Group by another dimension as well | One row per combination, with the ID and tag value repeated |
| Retagged project | Set, change, or remove the tag value within the range | Same ID, and a row for each value that has usage or cost |
| Upgraded project | Include a project that was upgraded | It can be listed under both a `claude_proj_` ID and a `chan_` ID |

The two unknown-key cases deserve separate tests because one mistake, a misspelled key, gives opposite results depending on whether the entry holds a value.

The last four cases share a requirement: the client can't treat a project as a single row. It should sum rows that repeat an ID and accept both ID prefixes. In Java and PHP the bucket parameter is `timeBucketWidth`, and in C# and Go it is `TimeBucketWidth`.